**Someone told me the BillingMart plugin for Claude only makes invoices. Is that all it covers?**

No, invoices are just one part of it. According to its Claude marketplace listing, the key features of BillingMart's MCP server include creating draft invoices and estimates, finding clients, and reviewing invoice statuses and payment records. The listing also names managing recurring billing and tracking time, expenses and mileage. On the reporting side, the server gives access to accounts receivable reports (money that clients owe), accounts payable reports (money owed to others) and financial reports. Note that the invoices and estimates it creates are drafts.